**Approving Bash in general while blocking one script**

You can let an agent run safe shell commands such as `echo 'Hello from hooks example!'` and still have `./foo.sh --help` blocked. In the Claude Agent SDK for Python, `ClaudeSDKClient` does this with options that auto-approve the Bash tool and add a function, invoked by the Claude Code application, that denies commands containing `foo.sh`. The two pieces are `allowed_tools=["Bash"]` and a `PreToolUse` hook.

```python
from claude_agent_sdk import ClaudeAgentOptions, HookMatcher

async def check_bash_command(input_data, tool_use_id, context):
    if "foo.sh" in input_data["tool_input"].get("command", ""):
        return {"hookSpecificOutput": {
            "hookEventName": "PreToolUse",
            "permissionDecision": "deny",
            "permissionDecisionReason": "Command contains invalid pattern: foo.sh"}}
    return {}

options = ClaudeAgentOptions(
    allowed_tools=["Bash"],
    hooks={"PreToolUse": [HookMatcher(matcher="Bash", hooks=[check_bash_command])]},
)
```